**Filtering headers in a request logger**

A logging proxy can see every HTTP header, including the ones that authenticate you to the Claude API. When the log is meant for preserved-thinking diagnosis on a model such as Claude Opus 5.5, configure it to keep just `anthropic-beta` next to the JSON body, and never to write `Authorization` or `x-api-key`. Nothing is lost by filtering, since the replay tool ignores the rest. That tool, `drop_block_probe.py`, also warns about any capture carrying a credential.